A fifth-grade teacher inherits a class midyear. Before teaching a new math topic, she wants her plan to state what students should already have learned.

The `k12-lesson-plan-creation` skill in the GitHub repository anthropics/k12-teacher-skills builds this into every math lesson when the Learning Commons Knowledge Graph is connected. After the target standard is resolved and its identifier, `caseIdentifierUUID`, is stored, the skill has Claude look backward along the progression of standards:

```
find_standards_progression_from_standard(caseIdentifierUUID, direction="backward")
```

From the result Claude extracts the single primary prerequisite standard, word for word, and places it in the LEARNING GOAL section of the lesson plan. The skill calls this step non-negotiable and says that not naming the prior standard is a critical failure.